After CAISey, CAIS's assistant, answers an opening question, the `session_id` in that answer is what Claude uses to continue the thread it started. Two further messages can go there: a reply telling CAISey which household is meant, and a single follow-up. Calls on one thread never overlap, since each waits until the previous call has been answered. Anthropic's Claude for Financial Advisors plugin sets this sequence out in its file `ask-caisey.md`, which covers reads made with the `ask_caisey` tool.